When a connector published in Claude's directory is failing or slow, its owner needs to find out what is going wrong. A health score, error rates and latency give a quick overall reading, and error breakdowns for each tool help pinpoint what is failing. Connector owners find all of these on the Claude connector observability dashboard, a public beta that Anthropic announced on June 8, 2026.